**Code review: summarizing a List Review Cases response in Python**

This function handles the parsed JSON body of a 200 reply from the Claude API's beta List Review Cases endpoint (`GET /v1/compliance/review/cases`), which lists review cases about messages that Anthropic flagged.

```python
def summarize(body):
    for case in body["data"]:
        if case["status"] == "open":
            print(case["id"], case["enforcement_action"]["type"])
    return len(body["data"]) > 0  # True means: fetch more
```

**Comment 1: the status test never matches.** `status` arrives as an object, such as `{"type": "open"}`. Comparing it with the string `"open"` is always false, so nothing prints. Compare `case["status"]["type"]` instead.

**Comment 2: the enforcement field is the deprecated one.** `enforcement_action` is a single object such as `{"type": "refusal"}`, or null when no refusal applied, and indexing the null raises an exception in Python. It also never reports warnings or bans. Its replacement, `enforcement_actions`, is an array of typed objects such as `[{"type": "refusal"}]` that can also contain `warning_letter` and `organization_banned`.

**Comment 3: paging is decided from the wrong field.** The body has two top-level fields, `data` for the cases and `next_page` for the pagination cursor. A page can be short or even empty while the cursor is set, so the length of `data` says nothing about whether more pages remain. Stop only when `next_page` is null.

```python
def summarize(body):
    for case in body["data"]:
        if case["status"]["type"] == "open":
            actions = [a["type"] for a in case["enforcement_actions"]]
            print(case["id"], actions)
    return body["next_page"]  # None on the last page
```

The caller sends the returned cursor as the `page` query parameter, with the filters and sort order unchanged.